**I'm new to plugins. With Image Upscaler from the Claude marketplace, I assume the `image-upscaler` part is also meant for requests like "sharpen this" or "make it higher resolution", even if I never say the word "upscale". Correct?**

Correct, going by how the component is described. The Claude marketplace listing for the Image Upscaler plugin gives `image-upscaler` this instruction: "Use whenever the person asks for an image to be upscaled, enlarged, enhanced, sharpened or made higher resolution, for print or a large screen." Sharpening and higher resolution are both named there, alongside upscaling, enlarging and enhancing. The description adds that the component makes the result as a finished file. Keep in mind that the plugin is listed as working on an image from your MegaScenes library, enlarging it to 2x or 4x.